A failed check of your self-issued server certificate stops the setup of a Claude Enterprise MCP tunnel, since the certificates are created and checked ahead of deployment. After a pass, load the pair into the cluster from the directory that contains `tls.crt` and `tls.key`:

```bash
kubectl -n mcp-tunnel create secret generic tunnel-tls \
  --from-file=tls.crt --from-file=tls.key
```

The proxy finds that Secret through a new `certificates` block, swapped in for the old one in `values.yaml`:

```yaml
certificates:
  serverCertSecret: tunnel-tls
```

This is the final step of "Your own server certificate".